`client.skills` is the non-beta SDK entry point to the Claude API's Skills API, which manages Agent Skills (folders of instructions, scripts, and resources that extend Claude). Switching to it is part of the first step in leaving the `skills-2025-10-02` beta: remove the `anthropic-beta: skills-2025-10-02` header from requests, and replace `client.beta.skills` with `client.skills`. Some languages spell both names differently:

| Language | Old call | New call |
| --- | --- | --- |
| C#, Go | `client.Beta.Skills` | `client.Skills` |
| Java, Rust | `client.beta().skills()` | `client.skills()` |
| PHP | `$client->beta->skills` | `$client->skills` |